Saving only the last response seemed sensible to the developer of a debate-coaching tool, whose long case files from `claude-opus-5-6` take two requests to finish. Then the stored assistant turn turned out to have its text but no thinking block.

The tool uses Resumable Messages, a Claude API beta (header `resumption-2026-10-08`) in which a paused turn continues in a later request through a resumption token. The final assistant turn is put together from the complete blocks of every response, not from the last response alone. Take a case where response 1 completes a thinking block and then reaches `max_tokens` inside a text block. Response 2 delivers that text block whole, with the earlier output and the new output together. The finished turn is the thinking block from response 1 plus the text block from response 2. The unfinished item in `incomplete_content` of response 1 is not added.